**Timeline: how Anthropic arrived at Agent Skills**

Anthropic's article "Building agents with Agent Skills: Equipping agents for specialized work," dated January 22, 2026, set out to explain why the company stopped building specialized agents and started building skills. The sequence it describes runs as follows.

**Early assumption.** Anthropic once expected agents in different domains to look very different. A coding agent, a research agent, a finance agent and a marketing agent each seemed to need separate tools and scaffolding, and the industry initially embraced this domain-specific model.

**Since late 2024.** The article named three developments from this period. MCP became the standard for agent connectivity, with rapid adoption from industry leaders and the developer community. Claude Code launched as a general-purpose coding agent. Anthropic also launched the Claude Agent SDK, which by the article's date provided a production-ready agent out of the box.

**A change of approach.** As models grew more intelligent and agent capabilities progressed, Anthropic came to treat code as an interface through which an agent can do almost any digital work. It now builds general agents that work through code in place of one agent per domain.

**A recurring gap.** Building and deploying these agents exposed the same problem repeatedly: they had intelligence and capabilities, but not always the expertise needed to handle real work effectively.

**The response.** That gap led Anthropic to create Agent Skills, which are organized folders of instructions, scripts and resources built around a SKILL.md file. Agents discover a skill and load it on demand for specialized work. By packaging workflows, best practices and scripts in a form an agent can access and apply, skills are meant, in Anthropic's words, to "turn a capable generalist into a knowledgeable specialist."